**I use plan mode in Claude Code all day, and I nearly always end up picking "auto-accept edits". Is there a faster way to choose it?**

Press Shift+Tab. Claude Code 2.1.2, released on January 9, 2026, added that keyboard shortcut in plan mode for quickly selecting the "auto-accept edits" option. It pairs well with an addition from two days earlier: Claude Code 2.1.0 (January 7, 2026) introduced the `/plan` command, which enables plan mode directly from the prompt. Together they give you `/plan` to get into plan mode and Shift+Tab to pick "auto-accept edits" once you are there. The shortcut requires version 2.1.2 or later.